**`managed-agents-2026-04-01` on session requests that involve files**

`managed-agents-2026-04-01` is the Managed Agents beta, and who sends it on a session request to a self-hosted Claude Managed Agents server depends on the client. SDK session calls include it without any action from you. The `ant` CLI needs it spelled out: session commands take `--beta managed-agents-2026-04-01` on top of `self-hosted-files-2026-12-09`, the preview Files API beta, which is also passed with `--beta`. With cURL, `self-hosted-files-2026-12-09` goes into the `anthropic-beta` header.